**Plenty of numbers, no direction**

Leila, a marketing coordinator preparing for strategy interviews, calculates every ratio she can find in a practice case and still has no point of view.

When she uploads the case to Claude, she can ask which questions to focus on. In Claude Academy's case practice example, Claude supplies a practice guide beside the spreadsheet model. It lists key questions to answer: what drives the current profitability issue, which business segment offers the best growth opportunity, what the risks are and how to mitigate them, and what success looks like in 12 months.

The guide also names analyses to complete: a profitability breakdown by product line, customer segment economics (CAC vs. LTV by segment), competitive positioning, and growth scenario modeling. Leila can use a guide of this kind to choose which calculations to run before writing her recommendation.